**Q: Which Claude Agent SDK option configures sandboxing? Same name in Python?**

It is `sandbox`, and yes, the name is identical in TypeScript and Python. The option controls sandbox behavior for tool execution. You set it in the options object passed at the start of a session, which is `Options` in TypeScript and `ClaudeAgentOptions` in Python, and like every field there it is optional.

It addresses a different question from the permission options. `permissionMode` / `permission_mode` governs what the agent can do without approval, and `allowedTools` / `allowed_tools` lists the tools whose calls are pre-approved. The `sandbox` option concerns sandbox behavior when tools execute.